**Our team lives in notes. Which Manatal records can Claude write notes on through the plugin, and which notes can it read back?**

The Manatal plugin for Claude can add notes to four kinds of record: candidates, contacts, jobs and organizations. The tools are `add_candidate_note`, `add_contact_note`, `add_job_note` and `add_organization_note`. For reading notes back, it has three list tools: `list_candidate_notes`, `list_contact_notes` and `list_job_notes`. Candidates, contacts and jobs therefore each have an add tool and a list tool for notes. For organizations, the plugin's listing in the Claude marketplace shows `add_organization_note` without a corresponding list tool.